**Loose confidence calibration**

Loose confidence calibration means that the confidence an AI model states is only loosely matched to how reliable the model actually is. Claude Academy's course on AI capabilities and limitations lists it among four fingerprints of fine-tuning, next to sycophancy, verbosity and over-caution. It traces back to the human judgments about good responses that fine-tuning uses, and the course says it appears in every AI model.